**Rolling out MCP tasks on only some requests**

A server author did not have to support tasks everywhere at once, nor time a release to match client releases. Starting with the request types where tasks paid off most and leaving the rest unchanged was acceptable, while clients took advantage of tasks only where they were available. This partial, uncoordinated rollout was what the Model Context Protocol (MCP) proposal SEP-1686 (Tasks, created 2025-10-20) permitted. Since that document preserves the design as it was accepted, the current MCP specification is where today's rules are found.